Review the admin entries in any member-sync script you run against a Claude Console organization. If the other system tells the script to remove an admin or assign a different role, that request was once rejected but may now take effect. The cause is a January 7, 2027 change under which the Admin API became able to manage admins in most Claude Console organizations.